A recipe-publishing app lets Claude fix quantities in recipe files. Claude asked to change one "1 cup" to "2 cups", and the Python handler's replace call altered all three places where the phrase appeared.

In the Claude API's text editor tool (`text_editor_20250728`), the `str_replace` command takes `path`, `old_str` and `new_str`, and it replaces exactly one occurrence. The handler must return an error when `old_str` matches zero times or more than once.

```python
def str_replace(text, old_str, new_str):
    matches = text.count(old_str)
    if matches != 1:
        raise ValueError(f"Expected 1 match, found {matches}")
    return text.replace(old_str, new_str)
```

The file is left unchanged in the error case. The app reports the message in a `tool_result` with `"is_error": true`, so that Claude can recover.